While writing an internal reference sheet for her architecture studio, Renée types out the names of everything an assistant can call in the studio's work tracker. A reviewer flags three names with dashes as typos, since all the other multi-word names use underscores.

They are not typos. The monday.com connector in the Claude marketplace has three tools with hyphenated names:

```
create-sequence
get-timeline-items
create-timeline-item
```

Renée's sheet should keep those hyphens exactly. The same monday.com connector also includes these tools, written with underscores:

```
create_workspace
list_workspaces
create_folder
move_object
manage_agent
```

Two spelling details are easy to miss. `create_workspace` is singular and `list_workspaces` is plural, and likewise `create-timeline-item` is singular while `get-timeline-items` is plural.